**Cleaning up after a failed remote video subscription (Zoom Video SDK, Windows)**

A window is created and recorded for a remote user before the subscription is attempted in the Zoom plugin's Windows rendering example, so a failure leaves work to undo. When `subscribeWithView` returns anything other than `ZoomVideoSDKErrors_Success`, the code prints the user's name with the error and then runs:

```cpp
// Cleanup on failure
DestroyVideoWindow(hwnd);
m_userWindows.erase(user);
```

The canvas map needs no undoing, because `m_userCanvases[user] = canvas;` executes only on the success branch. This logic sits in the `SubscribeToUser()` method of `VideoCanvasManager`.